Wonda, the Claude-powered coaching layer built for Wondr Health, had an architecture designed for production from day one, not as a prototype. The team established its behavior on synthetic data outside Wondr's systems. Working this way kept real participant health information out of the build, and it also surfaced the modernization work that Wondr's environment would need for production.